Before trying a new tool, freelance photographer Lena likes to know two things: where the work on her pictures takes place, and what material the tool touches. She is considering a Claude plugin for resizing and converting shots from a recent food shoot.

The Claude marketplace listing for the ZSky plugin answers both questions in one sentence: "Everything runs on your machine, on files you provide." By the listing's account, all of ZSky's tasks happen on the user's own computer, including thumbnails, ad sets, exact sizes, file conversion and contact sheets. The inputs are the files the user hands over. For Lena, that means ZSky's resizing and conversion run on her machine, on the food photos that she provides.